**A frozen session, and one that won't rerun**

Kwame, a DevOps engineer, finds two dead rows in Claude Code's agent view, the research-preview screen opened with `claude agents`. One was a refactoring conversation and the other was running a shell command. He worries the refactoring history is lost.

The supervisor, the process behind background sessions, runs each session's terminal in its own host process. When that process dies or stops responding, Claude Code shows the reason and offers a restart. In both cases the conversation is saved and the restart resumes it, so his refactoring session comes back.

The other row behaves differently. Claude Code never restarts a row running a shell command, whether from `Enter` or from `claude attach`, because that would run the command again. The row's message and `claude attach` both say the command isn't run again.